Claude Platform on AWS uses the same data retention policy as the first-party Claude API (`api.anthropic.com`), and Anthropic is its data processor. It should not be confused with Amazon Bedrock. On Bedrock the cloud provider is the data processor, so that platform's own data retention and compliance policies are the ones to read for its controls.